**Q: I write Claude skills myself, so I'm curious how Anthropic's clinical-trial-protocol skill in anthropics/healthcare handles its step files, and what it does when one of the steps breaks.**

A: Each step is a subskill, a markdown file of instructions in the `references/` directory, and the skill tells Claude to load these on demand. Claude is to read a step's file only when that step is ready to execute, not before, and then carry out all the instructions inside it. The stated reason is that pre-reading every subskill wastes context and memory. For failures, the skill instructs Claude to ask the user whether to retry or exit, and to save the current state so the workflow can be resumed later.